Sessions come and go as an application runs, while the agents and environments behind them seldom change. Claude Managed Agents recommends a different tool for each group. The dynamic side, called the data plane, is driven from application code through the SDK, as in this Python call:

```python
session = client.beta.sessions.create(
    agent=AGENT_ID,
    environment_id=ENVIRONMENT_ID,
)
```

The agent and environment behind those two IDs make up the control plane. They are best defined in files under version control, which a person or a CI job syncs with the `ant` CLI.